**Q: Accepted the Enterprise Frontier Safeguards terms on Claude Platform. How can I tell it worked?**

Open the Programs page in the Claude Console, at https://platform.claude.com/settings/programs, and look for **Configure**. Once that appears, you have access. The check happens in the Console, even though you accepted the terms in the Verification Portal.

If **Configure** is missing, the setup guide for Enterprise Frontier Safeguards (EFS, in beta) lists the cases to check at the end of its "Accept the terms" part. Seeing **Configure** also doesn't mean that EFS is fully running. EFS users continue by adding cloud resources, and EFS turns on only after a workspace is set up as well.